A support engineer at a publishing company finds a file ID in an application log. She wants information about that file, and she has no use for the file's contents. The beta Files API of the Claude API handles this with Get File Metadata, a `GET` request to `/v1/files/{file_id}`:

```
GET /v1/files/{file_id}
```

She substitutes the ID from the log for `{file_id}` and ends the path there. Metadata means information about the file rather than the file itself, and the API keeps the two apart: adding `/content` to the path would make the request Download File. She also checks the method before sending, because `/v1/files/{file_id}` is shared with Delete File, which uses `DELETE` on the same path. For metadata, the method is `GET`.